# Flashcards: tools, history and sampling rules on recent Claude models

**Front:** Which advisor tool `model` values fail when Claude Sonnet 5.5 is the executor?
**Back:** Claude Opus 4.8, Claude Opus 4.7, Claude Opus 4.6, Claude Sonnet 5 and Sonnet 4.6. Each pairing returns a 400.

**Front:** An earlier message was edited in a Claude Sonnet 5.5 conversation that contains thinking blocks. Is a 400 certain?
**Back:** No. The history-editing check, which ties a thinking block to its conversation, covers this model, but with `prefix_mismatch_behavior` unset the failing request might or might not be rejected.

**Front:** When does Claude Sonnet 5.5 accept `block_binding` inside `thinking`?
**Back:** Only while thinking is on.

**Front:** Write the computer-use `tools` entry for Claude Opus 5.5.
**Back:** `{"type": "computer_toolset_20260801"}`. It needs no beta header, and it carries no `name` and no display size.

**Front:** Where does `computer_20250124` fail for Claude Haiku 5.5?
**Back:** On the Claude API and Google Cloud. Send `computer_toolset_20260801`.

**Front:** Which models treat `temperature`, `top_p` and `top_k` as removed?
**Back:** Claude Opus 5.6, Claude Sonnet 5.6, Claude Opus 5.5, Claude Opus 5, Fable 5/5.1/5.2 and Opus 4.8/4.7. Sending one is a 400, so delete it.

**Front:** What is the exception in that list?
**Back:** Claude Sonnet 5.6 can accept a default value before API version `2026-10-21`.

**Front:** How does Claude Haiku 5.5 handle the three sampling parameters?
**Back:** It rejects a non-default `temperature` or `top_p` and any `top_k`. On API version `2026-10-21` it rejects any value of all three.